**Q: Beta API, system-role message, C# and Java. `List<BetaContentBlockParam>` gets rejected by the compiler now. What type is it expecting?**

It expects `SystemMessageContentBlock`, a block type specific to beta system messages in the Claude SDK majors for API version `2026-10-21`.

In the C# SDK v13, the content of a `BetaSystemMessageParam` is a `BetaSystemMessageParamContent`. That class holds either a string or a list of `SystemMessageContentBlock`, and the conversion from `List<BetaContentBlockParam>` no longer exists.

In the Java SDK v3, the full name is `BetaSystemMessageParam.Content.SystemMessageContentBlock`. It offers three factory methods: `ofText`, `ofToolAddition` and `ofToolRemoval`.

Non-beta system messages differ: in both languages, their blocks are `TextBlockParam`.